**What exactly goes in the request when I attach a service account to a Claude API workspace? Which IDs go where?**

The workspace goes in the URL and the service account goes in the body. For the beta Create Service Account Workspace Member endpoint, `POST /v1/organizations/workspaces/{workspace_id}/service_accounts`, the `workspace_id` path parameter is the ID of the workspace you are adding to.

The JSON body has two parameters. `service_account_id` is the tagged ID of the service account, and `workspace_role` is the role it should get in that workspace:

```json
{
  "service_account_id": "svac_01SDCCSbTxrXDpWc1phhtcfK",
  "workspace_role": "workspace_admin"
}
```

Authenticate with an OAuth access token that has the `org:admin` scope, because Admin API keys are refused on this endpoint.